The token that comes with a Claude refusal is worth keeping if your own code performs the retry. Sending it with the retry gets the previously cached part of the conversation billed at the cache read price, even though the second model has to cache the conversation afresh, since caches are per model. Applications that rely on server-side or client-side fallback skip this step, as it is handled automatically. Claude Platform calls the mechanism fallback credit.